**Is there a rule of thumb for matching effort to workload on Claude Opus 4.7? We run a repo-editing agent, some contract analysis and a budget-limited tagging job.**

Yes, and your three jobs land on three different levels. Effort, set with `output_config.effort` in the Messages API, controls how many tokens Claude spends on a response.

- **Repo-editing agent:** begin at `xhigh`, the starting point for coding and agentic use cases on Claude Opus 4.7.
- **Contract analysis:** treat `high` as the minimum, as you should for most intelligence-sensitive workloads.
- **Tagging job:** step down to `medium`, the level for cost-sensitive workloads.

Leave `max` alone until your evals show measurable headroom at `xhigh`. The API default on Claude Opus 4.7 is `high`, so the agent and the tagging job both need an explicit value.